A hotel group has a parent organization and regional organizations on Claude Enterprise. A developer at headquarters wants spend per cost code for one region's claude.ai projects and plans to reuse the credential that head office already holds.

That credential won't do the job. Reporting by project and project tag in the Usage and Cost Analytics API, which is in beta (header `analytics-usage-cost-2026-08-24`), requires an Analytics API key with the `read:analytics` scope. A parent organization's key can't report by project tag, the key-and-value label such as `cost_code` and `CC-4410` that an organization sets on a project.

The developer needs help from the regional organization's primary owner, who turns on the Analytics API and creates the key. With the Python SDK, the developer puts that key in the `ANTHROPIC_API_KEY` environment variable, and `anthropic.Anthropic()` reads it from there.